A QA engineer drives a test kiosk through a desktop driver that already handles screenshots, clicks and magnified views. For one test suite she wants the model to work from full screenshots alone, and she has been commenting out the magnify method before each run.

The beta computer toolset in the Anthropic TypeScript SDK has an option for this. The toolset, `computer_toolset_20260801`, is one `tools[]` entry holding desktop tools such as `screenshot`, `left_click` and `zoom`, and it is used by subclassing `BetaAbstractComputerToolset20260801`. The `configs` option turns an individual tool off, so the method can stay in her class:

```ts
const desktop = new MyDesktop(backend, {
  confirm,
  configs: { zoom: { enabled: false } },
});
```

Here `MyDesktop` is her subclass, whose constructor passes the options to `super(options)`. `backend` reaches the desktop, and `confirm` is her approval callback.